A product manager at a regional bank is drafting requirements for software that would carry out multi-step tasks on its own, and she wants to know what is expected of such a system in her industry. Anthropic's financial services guide to building autonomous AI agents sets out three demands. The agents need to understand complex regulations, they need to handle sensitive data securely, and they need to explain every decision they make. The guide's reason is the cost of failure: "One wrong calculation or data breach can trigger serious consequences." It frames the whole job as one that requires exceptional precision and accountability. She can use the three demands as headings in her requirements document, one each for regulatory understanding, secure data handling and explanation of decisions.